**Q: Our build images run Node 18. Can we add the Claude TypeScript library there? And if we upgrade, is any newer Node release good enough?**

Node 18 isn't supported. The Anthropic SDK for TypeScript (`@anthropic-ai/sdk`) supports Node.js 20 LTS or later, where LTS stands for long-term support, so 20 is the lowest version number that qualifies.

A second condition answers your other question: support is limited to non-EOL versions, meaning Node.js releases that have not reached end of life. A release numbered 20 or higher still drops out of the supported set once its end-of-life date passes. Before choosing a new base image, look up the release's status at endoflife.date/nodejs and pick one that meets both conditions.